**A package that is still listed after removal**

A leftover package halts the swap from the standard to the offline package of Claude Desktop on third-party (3P) on Windows. In that situation provisioning must not be attempted, users must not be asked to sign out, and the case goes to the administrator's Anthropic representative. Whether anything remains is determined once the removal has run, by listing the packages again with this PowerShell command:

```powershell
Get-AppxPackage -AllUsers -Name Claude
```